**When a looser account block needs two relaunches**

A user may have to quit and open Claude Desktop twice before newly permitted accounts work. That happens in standard Claude Desktop earlier than version 6.28899.2, which waits for its next start to apply the change. From 6.28899.2, no restart is needed once the device receives a change that lets more accounts in. The changes in question are made in the Enterprise Admin Console, to the **Allowed organizations** list or the **Block other accounts after a member signs in** switch.